**Letting sandboxed Claude Code reach the gateway and save files**

Looking up the gateway's name from inside a corporate launcher's sandbox on macOS takes a connection to `/private/var/run/mDNSResponder`, so a profile for Claude Desktop on 3P Code sessions allows that path as well as the gateway itself. Saving work and state needs write access too. Temporary locations are `$TMPDIR`, `/private/tmp/claude-<uid>/`, and `/private/tmp/claude-*-cwd`. The user's Claude Code settings live in `~/.claude` and `~/.claude.json`, and the latter's `.lock` and `.tmp.*` files must be writable as well. Add the project folder, and these are the minimum write and connect allowances for the launcher's sandbox.